Staff and servers take separate paths to Claude at one of South Africa's largest banks by client volume. Server-side use, including the agents that pick up when a client calls, runs through Amazon Bedrock. People go through Claude Enterprise: head office teams such as HR and marketing use it directly, and developers use it as their way into Claude Code. This is the arrangement at Capitec, which adopted Claude across the business so that every part of the bank could serve clients better.